**Q: I'm new to this Slack plugin from anthropics/knowledge-work-plugins. Once it has found my messages for a standup, how does it decide what goes where?**

The plugin's `standup` command tells Claude to review the messages it found and sort them into three standup themes. "What I worked on" covers topics, projects or tasks you discussed or contributed to. "What I'm working on next" gathers any mentions of upcoming work, plans or follow-ups. "Blockers" holds questions you asked that went unanswered, issues raised, and explicit mentions of being stuck. This sorting is the third step of the command and comes after the search for your recent messages with `slack_search_public`.